**My old hillclimb adapter sets `category` on each example to group rows. Is that still the field to use?**

The singular `category` field belongs to schema v1. In the hillclimb state schema (v2), an `Example` (one row of the eval set) uses the optional `tags` array of strings, and its order carries meaning. The first entry, `tags[0]`, is the primary grouping key that the report UI clusters rows by, and it replaces `category`. Every further entry acts as a secondary filter.

```json
"tags": ["math", "multi-step", "long-input"]
```

With that array the row is clustered under `math`, while `multi-step` and `long-input` serve as filters. When you update the adapter, place the former category value first, and avoid sorting the array in a way that moves it out of that position.